Bradley Axen, Head of AI Capabilities at Block, was asked by Anthropic in an interview published October 8, 2026 what advice he had for other engineering teams working with frontier models. He answered that organizational maturity comes when context and organizational knowledge are remembered "at a system level, not an individual level." He noted that Block has thousands of people working with AI, who are learning what works as individuals and improving the systems around them.